# Worked example: a transport SEP reaches the official MCP SDKs

Suppose a change to a Model Context Protocol (MCP) transport has been proposed through the SEP process, the route for protocol changes, and has been accepted. This walkthrough shows what the MCP SDK Working Group does with it.

**Ownership stays upstream.** The change is owned by the relevant working group or the Core Maintainers. The SDK Working Group is a downstream consumer of accepted SEPs: it implements them, it does not author specification sections, and it coordinates the timing of the reference implementation with the group that originated the SEP.

**Sequencing is coordinated with the Transports Working Group.** Because every SDK contains a substantial amount of transport implementation, the two groups coordinate on rollout sequencing whenever a transport SEP lands.

**Release plans are matched to the specification date.** The SDK Working Group lines up Tier-1 SDK release plans with the date of the specification version, so that the feature reaches each SDK on the timeline its tier requires.

**Unclear wording travels back.** If maintainers of two language SDKs read a passage differently while implementing it, the working group is where they share that experience and raise the ambiguity with Core Maintainers.

The group's initial charter, dated 2026-04-28, listed three active work items, two of which had this character:

* Support for the 2026-06-30 specification across Tier-1 SDKs was in planning, targeted 2026 Q3, and was championed by per-SDK maintainers.
* Cross-SDK guidance for stateless transport adoption was in progress, targeted 2026 Q2, and was championed by the WG Leads.

The third item was a recurring quarterly tier review, which the WG Leads also championed.